**Pointing all Claude Code telemetry at one collector**

When a single OpenTelemetry collector should receive every signal from Claude Code, two settings cover it: one address and one wire format. The format can be `grpc`, `http/json` or `http/protobuf`, and it goes in `OTEL_EXPORTER_OTLP_PROTOCOL`. The address, such as `http://localhost:4317`, goes in `OTEL_EXPORTER_OTLP_ENDPOINT`. If an administrator has set **OTLP endpoint** in the Enterprise Admin Console, terminal sessions exporting there ignore both variables and keep sending to the console's collector.

```bash
export OTEL_EXPORTER_OTLP_ENDPOINT=http://localhost:4317
export OTEL_EXPORTER_OTLP_PROTOCOL=grpc
```